**A complete curl request for creating a memory through Google Cloud**

*Can someone post a full curl command that creates a memory in a Claude memory store on Google Cloud (Anthropic managed)?*

This one calls the Claude API's beta Create a Memory endpoint through `claude.googleapis.com`:

```bash
curl https://claude.googleapis.com/v1/projects/$ANTHROPIC_GOOGLE_CLOUD_PROJECT/locations/global/workspaces/$ANTHROPIC_GOOGLE_CLOUD_WORKSPACE_ID/invoke/v1/memory_stores/$MEMORY_STORE_ID/memories \
    -H 'Content-Type: application/json' \
    -H 'anthropic-version: 2026-10-21' \
    -H 'anthropic-beta: agent-memory-2026-07-22' \
    -H "Authorization: Bearer $(gcloud auth application-default print-access-token)" \
    -d '{
          "content": "content",
          "path": "/P"
        }'
```

Set the three shell variables first: your Google Cloud project, your workspace ID and the `memstore_...` ID of the target store. Then replace `content` with your text and `path` with the location you want, beginning with `/`. A 200 response returns the memory object with its `mem_...` ID. Create operations default to `view=basic`, so the returned `content` is `null` unless you request `view=full`.